The `tar -tf` listing is one of two checks on a `tar` copy of a session's `/workspace` from a self-hosted Claude Managed Agents server. It should show the files that you expect to have saved. The other check looks at the copy step itself, which must have printed no error. After both pass, unpack the archive, and choose an empty folder as the destination.